# Troubleshooting: `CLAUDE_SDK_CAN_USE_TOOL_SHADOWED` in a TypeScript Claude Agent SDK app

**Symptom.** The app prints a `CLAUDE_SDK_CAN_USE_TOOL_SHADOWED` warning.

**Meaning.** Some tool calls can be approved without ever reaching `canUseTool`, the callback that decides calls that need approval. No change is required if the callback already receives every call you want to check. Otherwise, read the warning's text, because it identifies the option that approves those calls.

**Cause 1: bypass mode.** The warning starts with this text:

```text
canUseTool will not be invoked: permissionMode 'bypassPermissions'
```

The responsible option is `permissionMode: 'bypassPermissions'`. Claude Code applies the permission mode before the final callback step, and this mode approves each call that reaches the mode step unless the call is one of the actions no mode auto-approves. Deny rules and ask rules come earlier in the order, so they keep their effect in this mode.

*Fix:* put the callback's checks in a `PreToolUse` hook. That hook also runs for the calls that bypass mode approves.

**Cause 2: bare tool names.** The warning lists entries after this text:

```text
canUseTool will not be invoked for:
```

Each listed entry is an `allowedTools` item that consists of a tool name alone, as in this option:

```typescript
allowedTools: ["Read"]
```

*Fix:* remove every listed entry from `allowedTools`, which clears the warning. In `default` mode, calls that need approval then reach the callback, unless another allow rule matches them. Allow rules can also come from settings.json, so check that file if a call still skips the callback.